The head of communications at a regional bank hands over a mixed pile: a brand discovery report, two slide decks and several recorded sales calls. Written material and spoken material are different things, and she asks whether they get treated the same way.

Tribe AI's Brand Voice plugin for Claude Cowork sorts them first. Its `/brand-voice:generate-guidelines` command follows the instructions of the plugin's guideline-generation skill. Claude begins by identifying and classifying every available source as a discovery report, a document or a transcript. It then delegates work, as needed, to two agents: a document-analysis agent and a conversation-analysis agent. Their findings feed the later step in which the command synthesizes one set of guidelines, so her decks and her call transcripts both end up in the same result.